**Answering a call to `BetaWaitTool20261101`**

A call to the wait tool (`BetaWaitTool20261101`), which the model makes when it has nothing to do until a running tool call has a result, needs its own answer in the Claude beta Messages API. In the request that follows, the developer replies to the `wait` call with a `tool_result` of its own. Every result that is ready travels as a separate `tool_result`, carrying the `tool_use_id` of the call that it belongs to.